While testing the Claude login on a property-management portal, a developer watches the address bar fill with a long URL containing the scope, `state`, `nonce` and code challenge. He would prefer that his server hand those values over directly and that the browser carry almost nothing.

Sign in with Claude, currently in beta, supports this through a pushed authorization request (PAR). The portal's back end sends the authorization values to `auth.claude.com` itself, authenticating with its client assertion, which is a short-lived JSON Web Token issued by the app's identity provider. In return it gets a short-lived `request_uri`. From then on, the browser carries just two things to the authorization page: the app's client ID and that `request_uri`. The later steps, which check the callback, exchange the code and validate the ID token, use the values that the back end stored.